**Where single-session resource values go for self-hosted Claude Code runners**

When a container serves only one Claude Code cloud session, it needs just that session's CPU and memory allowance, with no multiplication. Two setups in a self-hosted environment (public beta on Team and Enterprise plans) use this sizing. The first is a runner started with `--capacity 1`, the setting recommended for hardening. The second is an on-demand runner, where the values belong on the submitted workload, for instance the pod template of a Kubernetes Job. The piece that submits that workload is your `spawn-runner` hook.